`stop_reason` has nine values in the Claude Messages API: `end_turn`, `max_tokens`, `stop_sequence`, `tool_use`, `pause_turn`, `refusal`, `model_context_window_exceeded`, `server_timeout` (beta), and `schema_enforcement_failed`. Each one names a cause for Claude ending its output. The field sits at the top level of the response, beside `stop_sequence` and `stop_details`, as this excerpt from a completed response shows:

```json
{
  "stop_reason": "end_turn",
  "stop_sequence": null,
  "stop_details": null
}
```